On a drone-photography marketplace, the captioning worker is launched by tooling whose environment the developer can't edit. He needs to tell the Claude client which AWS location to use from inside the code.

A Claude Platform on AWS SDK client accepts the region when it is created, as an alternative to the `AWS_REGION` environment variable. The option is `aws_region`, shown here in Python:

```python
from anthropic import AnthropicAWS

client = AnthropicAWS(aws_region="us-west-2")
```

Other languages name it differently. TypeScript and PHP use `awsRegion`, Go uses `AWSRegion`, Java and Rust use `.region()`, and C# uses `AwsClientOptions.AwsRegion`. A workspace is bound to a single AWS region, so the value he passes is the region of his workspace. All AWS commercial regions are supported.